A blank string, a passage of 1,100 characters, and a sentence containing `<instructions>` each break a requirement for custom Agent Skills on Claude Platform. The first fails because the value cannot be empty, the second because the cap is 1,024 characters, and the third because XML tags are not permitted. The field that carries these three limits is `description`, written in the YAML frontmatter of the Skill's `SKILL.md` file.